**I'm new to Claude Code mods. How do I put some things side by side and others stacked on top of each other?**

Wrap them in a `Box`, the element a Claude Code mod uses for layout. A `Box` arranges its `children` in a row with `flexDirection: 'row'` or in a column with `flexDirection: 'column'`. Props such as `gap` and `columnGap` add space between the children. Boxes nest, so a column can hold a row:

```javascript
Box({
  flexDirection: 'column',
  gap: 1,
  children: [
    Box({
      flexDirection: 'row',
      columnGap: 4,
      children: [Text({ children: ['a row'] }), Text({ children: ['of three'] }), Text({ children: ['items'] })],
    }),
    Text({ children: ['below'] }),
  ],
})
```

The inner `Box` sets its three items four columns apart, and `gap: 1` on the outer one leaves a blank row before the next child.